# What Makes an AI Agent Different, According to Anthropic's 2026 Report

Traditional software waits for a person to give it input. An AI agent, as Anthropic describes it in the foreword of The 2026 State of AI Agents Report, reasons through problems, makes decisions and takes action autonomously. The work that agents handle ranges from multi-step coding workflows to cross-functional business processes. Anthropic wrote that over the previous several months, agents had moved from experimental technology to infrastructure that enterprises use in production.

The report drew a consequence from this change. Once organizations rely on automated workflows and multi-step agentic systems, Anthropic argued, what they require from AI changes fundamentally. They need models with three properties: security when handling proprietary data, compliance with industry regulations, and robustness against adversarial attacks like jailbreaks.

Behind the report was a survey that Anthropic ran with the research firm Material in late 2025. The two organizations surveyed over 500 technical leaders in the United States, across company sizes and industries, to learn how organizations were using agents at the time and where they saw opportunity in 2026.

Anthropic summarized the results as a picture of a technology in transition along three lines. The first ran from task automation to strategic impact. The second ran from single-function pilots to cross-functional deployment. The third ran from incremental efficiency to fundamental shifts in how work gets done.